**I want to swap the logo on our live Sign in with Claude app. Does the homepage have anything to do with that?**

It does. A new logo sends a live Sign in with Claude OAuth app back to review, and sending a change for review requires the homepage to be on a proven domain. A proven domain is one that you verified by adding the DNS TXT record from the Claude Console.

There is one exception: a change that only removes the homepage or the logo doesn't need the proven domain. Replacing the logo with a new one isn't covered by it. Removing the homepage's hostname has its own cost, because it limits sign-in to test users. This feature is in beta, and the behavior can change.